GA4 Audit by Markifact, a Claude plugin for auditing Google Analytics 4 (GA4) properties, spreads its 58 checks across a range of areas. Its marketplace listing names settings, retention, attribution and data streams, and continues through traffic quality, events, key events, ecommerce, integrations and personal data in URLs. Events and key events are named separately in that list.